Financial services practitioners who want to see Claude handle analyst- and operations-grade work, and who want a walkthrough of deploying an agent against common workflows, have an Anthropic webinar aimed at them. The deployment it presents connects the agent to a team's existing data and tools. Billed as a practitioner's session on what Claude can do in this sector specifically, it can be watched on demand under the title "Claude for Financial Services: Putting agents to work."